An IT manager at an engineering consultancy told staff that their personal Claude accounts on the company's email domain would be brought into the organization by a set date. Now people are quoting different dates, and one heard the plan was dropped.

The Claude Compliance API tracks this process, called a domain claim, with three activity types at `GET /v1/compliance/activities`. `domain_claim_initiated` marks a domain capture claim started over personal accounts on verified domains. `domain_claim_deadline_updated` means Anthropic staff or an automated process moved a pending claim's migration deadline to a later or an earlier date. `domain_claim_cancelled` means a pending claim was cancelled before taking effect, so the personal accounts on the claimed domains will no longer be migrated or deactivated at its deadline.

```http
GET /v1/compliance/activities?activity_types[]=domain_claim_initiated&activity_types[]=domain_claim_deadline_updated&activity_types[]=domain_claim_cancelled
```